# Decision guide: which runner should a Claude app's eval use?

The runner is the part of an eval that runs a Claude-powered app against each case and records grades. With the claude-api skill, two questions settle where it comes from: does the project already have one, and is `node` or `bun` installed?

**A runner already exists.** Keep it. Before a hillclimb loop (repeated rounds of changing the app and re-scoring it) begins, check it for the properties of the skill's scaffold, such as resume, backoff, a per-case wall-clock ceiling, a failure sidecar and a harness-integrity gate.

**No runner exists, and `node` or `bun` is available.** Copy `shared/evals/report/runner-scaffold.mjs` into the repository and write the bodies of `loadCases`, `runCase` and `gradeCase`.

**No runner exists, and neither runtime is installed.** Python-only projects often look like this, and nobody needs to install a JavaScript runtime. Write the runner in the project's own language against the same contract, using `shared/evals/report/SCHEMA.md` as the field reference:

| Output | Required shape |
|---|---|
| Per-case results | rows in `results.jsonl` |
| Transcripts | `traces/<id>_rep<k>.json` |
| Errors | `errors.jsonl` |
| Variant directories | `baseline` or `v<N>` |

Matching the file layout is only part of the port. The new runner also carries over the `--variant`, `--model` and `--reps` flags, rep-aware filenames with resume, backoff, a wall-clock ceiling per case and a failure sidecar. It needs its own harness-integrity gate too: a sha computed over the runner file plus `_state.json.harness_paths`, which makes the runner refuse to start on a mismatch until the user approves again.